**Bring your own client, with a client secret**

**Bring your own client** also covers Claude Desktop managed MCP servers whose identity provider requires a registered client and rejects token requests that don't carry the client secret. The administrator registers an OAuth client with redirect URI `http://127.0.0.1:53280/callback` and obtains its secret. Three things are then filled in: **Client ID**, **Authorization server**, and the secret, supplied through either **Client secret** or **Client secret helper script**. The Enterprise Admin Console stores a **Client secret** value only for a Google Desktop app client.